A technical lead at a small game studio has one week to brief a junior developer on adding live video chat to a Unity project. The API reference for the Zoom Video SDK for Unity is long, and he wants to tell her which parts deserve attention first.

The Unity Reference Map, a file in the Video SDK skill of the partner-built Zoom plugin for Claude, names four API areas to focus on:

1. Core SDK wrapper classes.
2. Session context and init params, meaning the initialization parameters.
3. Audio/video helper wrappers.
4. Delegate/event interfaces for participant and media state.

He copies these four headings into her reading plan. With the API reference index at https://marketplacefront.zoom.us/sdk/custom/unity/index.html open, she studies those areas ahead of the remaining pages. The map's crawl summary counts 98 reference pages.